**Silly question, maybe: if my cache warm-up request to the Claude API sends "warmup" as the user turn, does Claude reply to it? Is that word special?**

No to both. In a prompt cache pre-warm request, a Messages API call with `max_tokens: 0` that loads a prefix into the cache, the user turn is only a placeholder. The model reads its content but never answers it, because no output is generated.

`"warmup"` is a convention with no special meaning. Any string works as long as it contains non-whitespace characters, so `"ping"` qualifies and a string made only of spaces does not.

```json
"messages": [{"role": "user", "content": "warmup"}]
```

Keep the `cache_control` breakpoint off this message. Put it on a block that your real requests share, such as the system prompt.